Describe a Sound is a tool in the Splice MCP Server, labeled Beta on Splice's Claude marketplace listing. It performs search in natural language: a music creator describes the sound they are after in ordinary words, and the tool searches Splice's catalog of royalty-free samples. Its stated aim is finding "just the right sound."